VoyageAI's API has a rate limit, so the Claude and MongoDB RAG tutorial in the Claude Cookbook (March 2024, Python) doesn't embed every downloaded article. It trims the article DataFrame, `combined_df`, to 500 documents for the demo, and the slice runs only if the DataFrame is longer than that. VoyageAI describes its limits at https://docs.voyageai.com/docs/rate-limits. The cap is stored in a variable called `max_documents`:

```python
max_documents = 500
if len(combined_df) > max_documents:
    combined_df = combined_df[:max_documents]
```